**Telling Claude which repository and pull request it is working on**

A workflow that asks Claude to act on a pull request should state the repository and the pull request number before anything else. That advice, titled "Always Include GitHub Context", comes from the solutions guide of Claude Code Action, the GitHub action in `anthropics/claude-code-action`. Two GitHub expressions supply the values, on lines labelled `REPO` and `PR NUMBER`, and the task follows. The guide's security review workflow begins its `prompt` input this way:

```yaml
prompt: |
  REPO: ${{ github.repository }}
  PR NUMBER: ${{ github.event.pull_request.number }}

  Perform a comprehensive security review:
```